**Q: How many roles can one person have in a Claude Console organization? I've been treating it as one role per user, full stop.**

There are two layers, so one role per user is only half the picture. In a Claude Console organization, the kind used for building with the Claude API, every member has exactly one organization role, for example admin or developer. On top of that, the member has a role in each workspace they can use. A workspace is a division inside the organization, such as one set up for a team or an environment.

Take a member whose organization role is developer and who can use two workspaces. That person has the single organization role plus two workspace roles, and an access review should cover both layers.